Claude Fable 5 can serve as a thought partner in Claude Cowork at the early stage of a task, and Anthropic recommends brainstorming with it there. During the conversation it can read shared files and use connected tools. Anthropic says it notices gaps while an idea is still easy to change and shows directions the user hadn't considered. When the task then begins in the same conversation, Claude Fable 5 already carries the goal, the constraints and the decisions settled along the way.